`cache_control` differences between two Claude API requests are not edits under preserved thinking, the check that matches each replayed `thinking` block to the conversation that produced it on models such as Claude Fable 5.2 and Opus 5.5+. The same holds for request parameters that sit outside `system`, `tools` and `messages`. Since its comparison ignores what the API ignores, the Python diff script `prefix_diff.py` skips both kinds of difference when it compares consecutive captured requests.